A technical writer asks Claude Code to audit a large set of help articles, and Claude hands the link checking to a subagent. The session is in auto mode. The result that comes back covers only some of the articles, and she wants to know why the delegated work is unfinished.

One explanation is auto mode's limit on responses with no safety verdict. Auto mode depends on server-side classifier review of actions, and after repeated responses without a verdict it can stop the work. When a subagent is the one that reaches this limit, the subagent halts before completing its task. Its work isn't thrown away: Claude receives whatever the subagent had produced, together with a note saying that auto mode stopped it.

Sending another message has Claude try again. Before Claude Code v2.1.280, these stops never happened, and each action without a verdict was simply denied immediately.